**Our cluster has no direct outbound route. Everything goes through a forward proxy, and the Claude apps gateway can't reach our identity provider at boot. Can it use the proxy?**

Yes, depending on the version. When the Claude apps gateway pod reaches the identity provider (IdP) only through a forward proxy, set `oidc.use_proxy: true` in `gateway.yaml`. On versions before v2.1.227, give the pod a direct route to each of the IdP's endpoints instead.

Some networks are tighter than that. If the pod also can't resolve the IdP's hostname, or the proxy refuses `CONNECT` to an IP address, the gateway's proxy-only egress setup is the one that applies, and it requires v2.1.277 or later.